**Planning a refactoring agent. I mount `main.py`, it rewrites the file, and my upload now holds the new code. Have I got the flow right?**

The last two steps won't work that way. Claude Managed Agents (beta) mounts files in the session sandbox as read-only copies. Your agent can read `main.py`, but it can't modify the original file that you uploaded.

For a modified version, the agent writes to a new path inside the sandbox. A workable flow has it read `/mnt/session/uploads/main.py` (the result of a `mount_path` of `/main.py`) and save the refactored code as `/mnt/session/outputs/main.py`. Files written under `/mnt/session/outputs/` become available through the Files API, scoped to that session, and you download the new version from there.